Progressive disclosure is the mechanism by which Claude uses skills, the folders of instructions, scripts, and resources for specialized tasks. When asked to complete a task, Claude reviews the available skills, determines which are relevant, loads those along with the information it needs, and applies their instructions. This helps prevent context window overload. Skills improve Claude's consistency, speed, and performance on many tasks.